Before renaming a method in a mobile app's networking layer, a freelance developer wants three things from Claude: locate the method, list everything that calls it, and add a small new piece of code right after it.

The Serena plugin, an MCP server in the Claude plugin marketplace, has tools that match these steps. For symbol-level code extraction, where a symbol is a named element like a class or method, it offers `find_symbol` and `find_referencing_symbols`. The first suits locating a definition, and the second suits finding references to it. For precise edits, Serena includes operations such as `insert_after_symbol`, which fits adding code after a given method. These are examples of Serena's tools, and the developer reaches them by asking Claude in plain language once the plugin is installed.